**When two answers to the same question differ**

Lena, a finance analyst at a chain of bakeries, notices that her monthly revenue figure doesn't match the one an automated agent produced for her manager. She wants people and agents to arrive at the same answer when they ask the same thing.

The Claude Marketplace listing for Omni Analytics, an AI analytics platform powered by Claude, names reliable, consistent data answers as one of the things it offers. Omni's explanation is that humans and agents alike can query and build on top of one foundation of logic and context about the organization's data, a foundation that is both governed and collaborative. In Lena's case, she and the agent would each work from that shared foundation, which is the basis for Omni's claim of consistency.